A translator with strong views about his profession wanted the public to read what he told Anthropic in a research interview. He planned to copy the transcript onto his own site in case no other route existed.

Anthropic Interviewer, the research survey tool on consumer products such as Claude Free, Pro and Max, may offer him one. For sessions completed on or after September 29, 2026, Anthropic may give a participant the option to make the interview publicly available. If he chooses it, Anthropic may publish the interview to support open research and public understanding. Publication is not promised: Anthropic may decide against sharing or publishing an interview, for example when it does not meet Anthropic's criteria. Publishing also carries risks, and an Anthropic blog post explains the choices and those risks.